**Containers that stopped during a long meeting**

Owen left Claude Code open on his MacBook with a docker process running in the background. After an hour in a meeting, with other heavy apps open, he found the process stopped.

Claude Code's memory-pressure stop may be responsible. On macOS and Linux, Claude Code stops running background tasks when the operating system reports critical memory pressure. It does so only if the session has been idle for at least 30 minutes and no turn or subagent is running.

The debug log settles the question: it says why tasks were stopped, or why a pressure event left them running. If Owen wants his tasks kept alive under memory pressure, he can turn these stops off with an environment variable:

```bash
export CLAUDE_CODE_DISABLE_BG_SHELL_PRESSURE_REAP=1
```